**Hooks tied to an agent's lifecycle in Claude Code**

Hooks that apply within one agent's lifecycle can be declared in that agent's frontmatter, for the PreToolUse, PostToolUse and Stop events. Skills and slash commands can declare hooks in their frontmatter as well, and hooks accept a `once: true` config. Plugin authors, once limited to command hooks, can supply prompt hooks and agent hooks. These hook changes were all part of Claude Code version 2.1.0.